**I manage Claude Code for our engineering group. How do I stop people from choosing any model they like?**

Use the `availableModels` setting, which is an allowlist of the models your users may select in Claude Code. As an administrator, you put it in managed or policy settings. To allow only the Sonnet and Haiku families, for instance, write:

```json
{
  "availableModels": ["sonnet", "haiku"]
}
```

Here `sonnet` and `haiku` are family names. Entries can also be narrower, such as a version prefix like `claude-sonnet-4-5` or a full model ID like `claude-sonnet-4-5-20250929`. With the list in place, Claude Code hides excluded models from the `/model` picker and rejects a `/model` switch to a blocked model with an error.